Two published sets of numbers look like natural comparisons and are not: the public Terminal-Bench leaderboard, and the version 4.0 results in the system card for Claude Opus 5.5, produced in Claude Code with effort at `max`. Neither is comparable with what Anthropic measured on Claude Managed Agents using Terminal-Bench version 3.0. Each of those scores is the raw share of a model's 148 attempts that passed, with 5 to 11 points of movement between single runs.